**Base64-returning tools and Claude Fable 5.1's classifiers**

A base64-returning tool is any tool whose result places base64-encoded data in the model's context. With Claude Fable 5.1, such tools can set off false positives in the safety classifiers, so that a benign request ends with `stop_reason: "refusal"`. The recommended fix is removal. Alongside compile-check phrasing and lesser-known programming languages, this is one of three situations that make false positives more likely.